**Q: Which `aud` value should my authorization server expect in the token that Claude Tag sends through federated agent access?**

It depends on what you entered when connecting the server. If you supplied the server's issuer identifier, `aud` is that identifier exactly as you entered it. If you left the issuer identifier empty, `aud` is the token endpoint URL exactly as registered. Either way, the claim is an array with one element, not a plain string.

You don't have to work it out yourself: the **Audience** row of the **Connect an authorization server** dialog shows the value. Compare your server's audience setting with that row when the server rejects Claude's grant.